**Q: I've built plenty of plain authorization-code flows. What does the callback look like once PKCE is involved for Zoom?**

The handler reads `code` from the query string, retrieves the `code_verifier` it stored before the redirect, and POSTs a form-encoded body to `https://zoom.us/oauth/token`. That body has four fields: `grant_type=authorization_code`, `code`, `redirect_uri` and `code_verifier`. The last one is what PKCE (Proof Key for Code Exchange) contributes: sending the original random verifier proves your app possesses it. The Zoom plugin's PKCE guide in Anthropic's knowledge-work-plugins repository builds the body like this:

```javascript
const { code } = req.query;
const code_verifier = req.session.pkce_verifier;

qs.stringify({
  grant_type: 'authorization_code',
  code: code,
  redirect_uri: process.env.ZOOM_REDIRECT_URL,
  code_verifier: code_verifier
})
```

In the guide's example, this string is passed to `axios.post` as the request body.